Halfway through a pull request for a pet food subscription service, a Go developer stalls on two type errors. She assigned a bare string for the code that may call her delivery tool, and a JSON string for its sample arguments.

Both settings are fields on `anthropic.ToolParam` in the Anthropic Go SDK for the Claude API, and both are slices. `AllowedCallers`, which enables programmatic tool calling (calls made from code execution), is a `[]string`. `InputExamples`, which supplies sample inputs, is a `[]map[string]any`. A single tool definition can carry the two together, with no beta namespace or header.

```go
{OfTool: &anthropic.ToolParam{
    Name:           "get_delivery",
    Description:    anthropic.String("Get a delivery by id. Returns it as JSON."),
    InputSchema:    anthropic.ToolInputSchemaParam{Properties: map[string]any{"delivery_id": map[string]any{"type": "string"}}, Required: []string{"delivery_id"}},
    AllowedCallers: []string{"code_execution_20260120"},
    InputExamples:  []map[string]any{{"delivery_id": "D-204"}},
}},
```

Because `AllowedCallers` is set, `Tools` also declares `CodeExecutionTool20260120Param`.